Gambit Robotics separates its long-term vision from its near-term opportunity. Its co-founders believe the future of the home is specialized, distributed robotics, including robotic arms capable of end-to-end cooking. In the near term, they see a massive opportunity in augmentation and assistance. Co-founder Nicole Maffeo put it this way in Anthropic's case study: "People primarily want assistance to make cooking easier, quicker, and to get better results, not end-to-end automation."